**What actually happens after I send a message to a Managed Agents session?**

Claude Managed Agents (beta) does five things when your application sends a user event, such as a `user.message`, to a session, which is a running agent instance inside an environment:

1. It provisions a sandbox, built according to your environment configuration.
2. It runs the agent loop, in which Claude chooses tools based on your message.
3. It runs the tools, with file writes, bash commands and other tool calls executing inside the sandbox.
4. It streams events, giving your application real-time updates.
5. It goes idle, and the agent emits `session.status_idle` once nothing is left to do.

Your code sends the event and reads the stream, and the service handles those five steps.